**Which headers can I set when fetching a session resource?**

*I'm writing a small wrapper around the Claude API and want typed options for the beta call that retrieves a Managed Agents session resource. What headers does it take, and what types should I give them?*

Get Session Resource (`GET /v1/sessions/{session_id}/resources/{resource_id}`) lists three headers, and each one is marked optional:

- `anthropic-version`, a string
- `anthropic-beta`, an array of `AnthropicBeta` values
- `anthropic-workspace-id`, a string

Note that only `anthropic-beta` is an array. Although the three are listed as optional, all the documented example requests send `anthropic-version` and `anthropic-beta`, and the Claude Platform on AWS example also sends `anthropic-workspace-id`.